New users of a birdwatching guide start from sample chats that a contractor generated months ago on the contractor's own account. Lately Claude Opus 5 continues those chats without error but seems unaware of the reasoning stored in them, although nothing in the messages was changed.

One possible cause is account standing. Thinking blocks hold a model's earlier reasoning, and the Claude API can leave out a block that another account produced if that account is no longer in good standing. The request succeeds, and the model answers without that block's reasoning. The rule covers requests to Claude Fable and Claude Mythos models, Claude Opus 5, Claude Opus 5.5, Claude Opus 5.6, Claude Sonnet 5.5, Claude Sonnet 5.6 and Claude Haiku 5.5.

It concerns where the block came from. Fixes for edited histories, such as keeping the conversation append-only, do not apply to it.